Proxies, gateways, and network sign-in pages sometimes reply to Claude Code as if they were the Claude API, returning a success status with an HTML page, an empty body, or unrelated JSON. When that happens on the non-streaming retry that follows a failed streaming request, Claude Code stops the turn without trying again. The message it shows is `API returned an empty or malformed response (HTTP 200) — check for a proxy or gateway intercepting the request.`